Teams writing services in Go or Java got official clients for the Claude API on December 17, 2024, each at the alpha stage. For Java, the alpha period ended on January 31, 2025, when the library entered beta. Go stayed in alpha until March 31, 2025, and reached its first stable release on May 22, 2025. The two libraries are the Go SDK (`anthropic-sdk-go`) and the Java SDK (`anthropic-sdk-java`).